Hundreds of tools spread over 30+ toolsets become available to Claude Code when it is connected to Unreal Editor through one marketplace plugin. Unreal's ToolsetRegistry is the mechanism that exposes them. Coverage ranges from automation testing, the Gameplay Ability System, widgets and State Trees to Sequencer, Control Rigs, Niagara, materials, blueprints and actors, a list the claude.com listing describes as incomplete. The plugin offering these toolsets is Unreal Engine Skills.